Two runs of a Claude Code workflow returned two different architectures, each matching what the engineers had requested. The same team said it took well under an hour to get a shopping agent and a merchant agent running locally, with live conversations succeeding on the first try. These results were reported by a customer testing Anthropic's commerce blueprint, in a testimonial in Anthropic's article on commerce agents.